Counted by family, the models that check returned reasoning before using it on the Claude API come to two Fable versions (5.1 and 5.2), two Mythos versions (5.1 and 5.2), two Opus versions (5.5 and 5.6), two Sonnet versions (5.5 and 5.6), and Claude Haiku 5.5. That makes nine, and moving between Managed Agents and the Messages API adds or removes none of them. The feature they share, which governs thinking blocks carried over from previous turns, is preserved thinking.